**Token Management: no hardcoded tokens**

The "Token Management" list in the server types reference of plugin-dev's mcp-integration skill opens with two rules for Model Context Protocol (MCP) servers in Claude Code plugins: "Never hardcode tokens" and "Use environment variables". In practice the configuration names a variable where the secret would otherwise go. This HTTP server entry takes its bearer token from `API_TOKEN`:

```json
{
  "internal-service": {
    "type": "http",
    "url": "https://api.example.com/mcp",
    "headers": {
      "Authorization": "Bearer ${API_TOKEN}"
    }
  }
}
```